Aiko teaches a community coding class and wants her students to see working code in which an agent finds a set of workflow instructions on a server and then uses them. So far she has cobbled together demos from guesswork, and she would also like written guidance on how to write those instructions well.

Both needs fall within the scope of the Skills Over MCP Working Group, which handles agent skills (rich, structured instructions for agent workflows) in the Model Context Protocol (MCP). Its scope includes reference implementations: SDK components and reference servers that demonstrate skill discovery and consumption patterns. It also includes documentation, in the form of specification sections and guidance covering skill authoring, discovery, and consumption. Aiko can look in the modelcontextprotocol/ext-skills repository on GitHub for the specification and the group's documents.